**Batch endpoint URL for Claude on Google Cloud, the Anthropic-managed one? And where does my workspace go?**

On Google Cloud (Anthropic managed), both the project and the workspace ID are part of the URL path. To create a Message Batch, post to:

```
https://claude.googleapis.com/v1/projects/$ANTHROPIC_GOOGLE_CLOUD_PROJECT/locations/global/workspaces/$ANTHROPIC_GOOGLE_CLOUD_WORKSPACE_ID/invoke/v1/messages/batches
```

`ANTHROPIC_GOOGLE_CLOUD_PROJECT` and `ANTHROPIC_GOOGLE_CLOUD_WORKSPACE_ID` are shell variables for your project and workspace ID, and the location segment is `global`. After `/invoke` comes the usual `/v1/messages/batches` path. This differs from the curl example for Claude Platform on AWS, which passes the workspace in an `anthropic-workspace-id` header. The body is the same `requests` array of `custom_id` and `params` entries that the Claude API accepts.